The sales reports in Amara's analytics product load slowly because every view asks an outside service for data again. As product manager, she wants to store recent results for reuse. She also needs readers to see when a number is old, and one customer's stored figures must never appear on another customer's screen.

Storing results for reuse is called caching, and the API Connections - Automations.app plugin in the Claude marketplace has a skill for it: `api-cache-and-freshness`. The listing from Automations.app says the skill designs "scoped API report caching, fresh retrieval, stale-result labeling and invalidation without cross-account leaks." Each part addresses one of Amara's concerns. Stale-result labeling marks old numbers, fresh retrieval fetches new ones, and invalidation discards stored results that should no longer be served. A cross-account leak is the mix-up between customers that she wants to prevent. She adds the plugin with "Add to Claude".